**Q: I deleted a response file from our EFS bucket in S3, but an older version is still there. How long does it hang around, and can I get rid of it now?**

That is expected with Enterprise Frontier Safeguards (EFS) customer-owned storage on Amazon S3, a beta feature. A Safety Case file or team response that expires, is replaced, or is deleted remains as an earlier version for the same number of days again as `ReviewExpiryDays` (`review_expiry_days` in Terraform), the expiry setting in the setup file. At the default, that's another 2,555 days. A summary's earlier version stays at most 3 days. To remove a file at once, delete all of its versions.